A podcast show-notes generator tags each studio's Claude API requests with a user profile ID. Its only backend engineer asks whether every studio must also be sent to Anthropic's portal to connect an account.

Usually not. A Verification Portal enrollment link lets an end customer use an Anthropic program, such as the Cyber Verification Program, through a developer's platform. Creating one can be skipped in two cases:

- None of the end customers needs an Anthropic program through the platform.
- Creating enrollment links isn't enabled for the developer's organization.

If no studio needs a program, the engineer builds nothing here.

One situation calls for more attention. Anthropic may tell a platform that its end customers apply for zero data retention (ZDR) from this link. ZDR has its own conditions and its own status field, and such a platform starts from those.